At closing time, a karaoke bar's song-queue bot must stop adding tracks. Its developer filters `queue_song` out of the tool list sent to `claude-haiku-5-5`, and the next request no longer reads anything from the prompt cache.

The `tools` array comes first in the cached prefix, so editing it in any way invalidates the cache for the whole conversation. Mid-conversation tool changes in the Messages API avoid this. Keep `queue_song` declared in `tools` and append a system message that withdraws it:

```json
{
  "role": "system",
  "content": [
    {
      "type": "tool_removal",
      "tool": {"type": "tool_reference", "name": "queue_song"}
    }
  ]
}
```

The withdrawal holds from that position onward. The feature is in beta, so the request needs `inline-tools-2026-09-15` or `mid-conversation-tool-changes-2026-07-01` as a beta header, with the first preferred on platforms that accept both. The message cannot come directly after a paused turn.